**Q: Checking my balance sheet mapping: the current portion of long-term debt goes with short-term debt rather than LT Debt, correct?**

Correct. In the SEC filings reference of Anthropic's 3-statement-model skill (model-builder plugin, anthropics/financial-services), both Short-term debt and Current portion of LT debt map to Current Debt, while Long-term debt maps to LT Debt.

The rest of the Consolidated Balance Sheets mapping: Cash and cash equivalents goes to Cash, "Accounts receivable, net" to AR, Inventories to Inventory, "Property, plant and equipment, net" to PP&E (Net), and Total assets to Total Assets. Accounts payable goes to AP, Retained earnings to Retained Earnings, and Total stockholders' equity to Total Equity.